**Before I remove a geo from our workspace's `allowed_inference_geos`: existing Claude Managed Agents agents pinned to it are grandfathered, right?**

They aren't. An agent's `inference_geo` pin is compared with the workspace's `allowed_inference_geos` list at three points: when the pin is set, when a session is created from the agent, and on each turn of that session. Once the list stops allowing the pinned geo, creating new sessions from that agent is blocked, and sessions already running refuse further turns.

Having been valid on the day it was set earns the pin no exemption, since workspaces depend on these checks for compliance and data residency. If those agents need to keep starting sessions, update their `model` objects to change or clear the pin. Claude Managed Agents is in beta.